Four entries are enough to show a test-running agent receiving an operator-level fact in a position that the Claude Messages API accepts. First comes the request, second the tool call with id `toolu_01`, and third the result `12 passed, 0 failed`, whose `tool_use_id` repeats that id. Only after the result has been delivered does the fourth entry appear. It is a mid-conversation system message, marked by `"role": "system"`, and this version is written for Claude Opus 5.6, which needs an introductory line.

```json
[
  { "role": "user", "content": "Check that the tests still pass." },
  {
    "role": "assistant",
    "content": [{ "type": "tool_use", "id": "toolu_01", "name": "run_tests", "input": {} }]
  },
  {
    "role": "user",
    "content": [
      { "type": "tool_result", "tool_use_id": "toolu_01", "content": "12 passed, 0 failed" }
    ]
  },
  {
    "role": "system",
    "content": "This app received the following while you were working. The remaining token budget is now 20,000 tokens."
  }
]
```